**Q: I'm a business analyst, not an engineer. A colleague told me Matillion's Maia would let me set up a data pipeline just by describing it. Is that accurate?**

Your colleague has it right, according to Anthropic's Matillion case study. Maia is Matillion's AI assistant, powered by Claude. You describe what you need in plain English, and Maia builds a production-ready data pipeline from that description. The case study lists self-service for non-engineers among the things Matillion does with Claude: business analysts can now build data infrastructure that previously required specialized engineering expertise. It also reported that customer teams were delivering more with their existing resources after Maia became generally available.